**Claude Desktop refuses a host key, but terminal `ssh` doesn't ask about it**

If `ssh` in a terminal signs you in, or goes straight to a password prompt, for a machine whose host key Claude Desktop refused, leave the password unentered and inspect the trusted keys. You want each fingerprint paired with its machine: `Server host key:` supplies the fingerprint, and the following `Host '<name>' is known` supplies the name. Check every pair against the named machine's own fingerprint. To get this output, rerun the same command with `-v -S none` added. A jump host that lacks a `Server host key:` line needs its own run of `ssh -v -S none <jump host>`.